# Anatomy of a Raw Frame in the Zoom Video SDK

Of the two rendering paths that the Zoom Video SDK offers on Windows, only one exposes the picture data. Under the Canvas API the SDK paints directly into the application's window handle (HWND). Under the Raw Data Pipe the application is the renderer, and what it receives is a series of YUV420 frames. The Zoom plugin in Anthropic's knowledge-work-plugins repository describes both paths and notes that the choice bears on quality, performance and capabilities.

A raw frame arrives in the `onRawDataFrameReceived` callback as a pointer to a `YUVRawDataI420` object. Two methods describe its size: `GetStreamWidth()` and `GetStreamHeight()`. Three more return its planes, the separate buffers for the Y, U and V samples: `GetYBuffer()`, `GetUBuffer()` and `GetVBuffer()`.

The planes are not indexed alike. The plugin's conversion example finds the samples for pixel (x, y) this way:

```cpp
int yIndex = y * width + x;
int uvIndex = (y / 2) * (width / 2) + (x / 2);

int Y = (unsigned char)yBuffer[yIndex];
int U = (unsigned char)uBuffer[uvIndex];
int V = (unsigned char)vBuffer[uvIndex];
```

Every pixel has its own Y sample, in rows `width` samples long. The U and V buffers share one index, which halves both coordinates and uses rows of `width / 2`. Because the division is between integers, pixels (0, 0), (1, 0), (0, 1) and (1, 1) all read U and V from index 0, while their Y indices differ.

Reading the samples does not put a picture on screen. The application still has to convert YUV to RGB and render the result to its window, for example through GDI, DirectX or OpenGL.